Marcus handles cloud spending for a software startup. The engineers want to build with Claude, and he asks whether that means a second set of logins and a separate bill, given that the company has already committed to a level of Google Cloud spending. With Claude Models on Google Cloud (Anthropic managed), the Claude Platform offering that Anthropic operates on Google Cloud, the answer to both is no. According to Anthropic, the team uses its existing Google Cloud IAM credentials, the access credentials it already has for Google Cloud. Usage draws down the company's Google Cloud commitment, and it is billed on a single Google Cloud invoice. Marcus can therefore count Claude usage against the commitment he already tracks.